**Why two map exports overwrote each other**

After following the self-hosted sandboxes quickstart for Claude Managed Agents, the maker of a hiking-route app notices that a file named `route.gpx` from one session has been replaced by another session's version. She had pictured each session getting a folder of its own.

The quickstart starts a single `ant` CLI worker that polls the queue continuously and runs every session in one process. This arrangement is called in process: the worker that claims a session also executes that session's tool calls, and it does so in one shared working directory. Sessions that write the same filename are therefore writing to the same place.

If she needs a fresh filesystem for each session, the alternative is sandbox per session, where a poller launches a new sandbox for every claimed session. Self-hosted workers are in beta (header `managed-agents-2026-04-01`) on the Claude API and Claude Platform on AWS.